When a teacher needs a graphic to project, Claude is told to place it on a dedicated page of the lesson's Design canvas, and that page carries the name "Teacher figures". Translated material or an additional printable also stays on the same canvas, but on a page of its own, laid out as a further series of artboards (one artboard per sheet of paper). Both placements are specified by the `k12-lesson-differentiation` skill, which is included with Claude for Teachers.